The Airwallex Developer Model Context Protocol (MCP) server brings three kinds of resources directly to Claude: Airwallex documentation, API references and sandbox testing tools. Its Claude marketplace listing gives the reason for bundling them, which is to help developers integrate with Airwallex capabilities. Reference material and testing tools therefore arrive through one connector.